Subagents take self-contained, bulky steps out of a Claude API agent's main loop. Each one runs a nested loop, absorbs its own heavy tool results and hands a single line back to the parent, and it can optionally run on a cheaper model. Two limits apply. A subagent starts a fresh prefix and shares no cache with the parent, and it is the wrong choice when the deciding model needs the intermediate context to judge well.